The cold-start-interview skill of Anthropic's ip-legal plugin (claude-for-legal repository) has Claude report every integration with one of three marks:

```
✓ [Integration] — connected (tested)
⚪ [Integration] — configured but not verified. Open your MCP settings to confirm.
✗ [Integration] — not found. [Feature] will fall back to [manual alternative]. [How to connect.]
```

The ✓ requires a successful response to a test, such as calling a simple MCP list or search tool, and is never given on configuration alone. The ⚪ applies when Claude has no way to probe the connector.